Several Claude features are absent from what Anthropic's docs list for Claude Mythos 5.2 and Claude Fable 5.2 on Amazon Bedrock, and the guidance for all of them is not to count on them. Mid-conversation tool changes and keep-tail compaction are in that group. A team that writes down its assumptions for a Bedrock rollout of either model should also strike one more item from the list: fallback credit.